**What the second request in a Claude conversation contains**

Three things travel together in the second request of a conversation with Claude: the question the user asked first, the reply Claude gave, and the user's follow-up. Sending only the follow-up would leave Claude without context, since the Anthropic API stores no messages. All three go into one list, which Python code passes as the `messages` parameter. Below, `client` is the API client, `model` names the model and `messages` is that three-entry list.

```python
message = client.messages.create(
    model=model,
    max_tokens=1000,
    messages=messages,
)
```